**Routing Sheet: Where Each Repair Goes After the Sort**

Sorting the failures of a plateaued `/claude-api hillclimb` run ends with a `vN/change.md` (the change record for round N) that contains bucket counts and no content diff. The user hears how many of the leftover failures are not gaps in the artifact, meaning the part of the Claude-powered app under tuning. Each cluster then gets its own handling, since one more content round aimed at all of them would miss most. The four non-content buckets route as follows.

| Bucket | Work lands on | Action |
|---|---|---|
| Grader disagreement | The grader | Correct-looking output was failed, or prompt and rubric conflict. Fix the grader and re-grade every variant. |
| Harness / infra | The harness that runs the eval | Repair it. Until then, leave errored cases out of the denominator. |
| Structural | The artifact's organization | Merge duplicated facts into one table, break up a monolith file, or fix the routing. |
| Variance | A decision for the user | Report best-so-far, and offer more reps (repeated runs per case) or a new target. |

Three cautions apply. For infrastructure failures that the harness recorded as zeros instead of errors, agree on a handling rule first and compare scores afterward. For structural cases, resist writing more of the same material: the model did not reach the existing text, so the remedy is rearranging it. For variance, check the size of the effect. The bucket applies when unchanged code flips between pass and fail by as much as a round of edits moves the score, which puts this lever at its noise floor.

To add reps, append them to the variant's `results.jsonl` and to baseline's for a fair comparison, then rebuild the report.